Creating or editing a GitBook markdown page, whether the work happens in a Git-synced repository, an IDE or any text editor, is covered by a specific skill in the GitBook plugin on the Claude Marketplace. That skill handles the writing, authoring, editing and formatting of GitBook documentation pages, and its name is write-docs.